**Q: My Claude Managed Agents coordinator already has a roster of specialists. If I turn on dynamic workflows, the run will pick from that roster, right?**

No. In Managed Agents (beta), a workflow run ignores the roster in `subagents.predefined_agents`. A workflow is a program the agent writes to run many agents in phases, and the server carries it out in the background as a run. That run draws on two pools: the agents you list in `workflows.predefined_agents`, and agents the workflow defines for itself. If you want your specialists available to runs, list them under `workflows` too.

The features are independent within the `multiagent_20261001` block, so an agent can run dynamic workflows with or without a roster and an advisor. Amazon Bedrock accepts only the older `coordinator` type, which can't start runs.